**`claude_args` in the Claude Code Base Action**

`claude_args` is an optional input of the Claude Code Base Action, the GitHub Action published as `anthropics/claude-code-base-action@beta` for running Claude Code in workflows. Whatever it contains is passed directly to the Claude CLI as additional arguments. Its default is the empty string `''`. A value that recurs in the action's README examples uses the `--allowedTools` flag with the tool list `Bash(git:*),Read,Glob,Grep`:

```yaml
- name: Run Claude Code with direct prompt
  uses: anthropics/claude-code-base-action@beta
  with:
    prompt: "Your prompt here"
    claude_args: '--allowedTools "Bash(git:*),Read,Glob,Grep"'
    anthropic_api_key: ${{ secrets.ANTHROPIC_API_KEY }}
```